**Q: Where in my Python tool loop does the "please send an update" nudge for Claude go?**

After the tool results. In Anthropic's beta example for the Claude API, each step appends Claude's response, exits unless Claude asked for a tool, then appends the `tool_result` blocks (`results`) as a user message. Once the silent-step counter `quiet_steps` is updated, a turn-scoped system message, which lasts until the next user message, is added if both limits allow. `REMINDER` is its text.

```python
messages.append({"role": "assistant", "content": response.content})
# ...run tools, fill results...
if response.stop_reason != "tool_use":
    break
messages.append({"role": "user", "content": results})
# ...update quiet_steps...
if quiet_steps >= QUIET_LIMIT and reminders < MAX_REMINDERS:
    messages.append(
        {"role": "system", "content": REMINDER, "clear_at": "next_user_message"}
    )
    quiet_steps = 0
    reminders += 1
```

The requests carry the betas `thinking-display-updates-2026-08-18` and `mid-conversation-system-clear-at-2026-08-21`.